The remote session endpoints of the Compliance API return transcripts of cloud sessions, including cloud runs of Cowork scheduled tasks, to Claude Enterprise organizations. They need a Compliance Access Key with the `read:compliance_user_data` scope. Call them on a regular schedule and store the transcripts that you must keep. The reason is timing: a user can delete a scheduled task at any time, the sessions from its runs are deleted with it, and the Compliance API cannot recover them afterward.